A hospital-equipment manufacturer has two remote build machines, one Windows and one Linux. Farah marked a firmware folder on the Windows machine as look-but-don't-touch, and did the same for the whole home directory on the Linux one. Claude edited files on both.

Each case is an exception to the read-only option in Claude Desktop SSH remote sessions, which is set with `mode` `ro` on an `allowedWorkspaceFolders` entry. On a Windows host, the session doesn't enforce `mode`. It also doesn't enforce `mode` for an entry that is or contains the SSH user's `~/.claude` folder, and `~`, the SSH user's home, is such an entry. On the Linux machine, Farah should list narrower folders; the read-only rules need Claude Desktop 2.31226.0 or later. Where a folder must not change, she uses the host's file permissions to keep the SSH user from writing to it.